**Reference card: the next request after each kind of response on a message thread**

On a Claude API message thread (beta, header `message-threads-2026-08-12`), a continue request sets `"thread": {"type": "continue", "previous_message_id": "<previous id>"}` and sends only new messages. What goes into `messages` depends on how the last response ended.

| Last result | Next request | `messages` |
| --- | --- | --- |
| An ordinary reply | Continue from its `id` | The next `user` turn |
| A reply containing `tool_use` | Continue from its `id` | A `user` message with the `tool_result` blocks |
| `stop_reason: "pause_turn"` | Continue from the paused response's `id` | `[]` |
| 404 error on that resume request | Create, with `system` and `tools` | The full conversation, paused response included |

**Tool row.** Start with the results. Placing the response that held the `tool_use` at the head of `messages` returns an error.

**Pause row.** The empty list is deliberate. While the turn is paused, the API rejects a new `user` message, so text the user types in the meantime has to wait.

**404 row.** The replay is built from the application's own copy of the conversation, so the paused response must be saved like any other message.

**Exception.** A request that enables Resumable Messages, also in beta, follows separate steps after a `max_tokens`, `server_timeout` or `pause_turn` stop.

**With the SDK thread helper.** The helper, created in Python with `client.beta.messages.thread(...)`, covers the last two rows. Calling `send()` without messages issues the resume request and replays if a 404 error comes back. The method is `Send()` in Go and C# and `send_message()` in Ruby. On every continue request the helper also drops `system` and `tools` and repeats the fixed fields, those such as `model` that must match the create request.